**`user` on a Compliance API local session**

The `user` object describes the authenticated user at the time of a Claude Compliance API local session. It is always set, and `user.id` is always populated. `user.email_address` is null in two situations: the user's account has been deleted, or the user is no longer a member of an organization the key may read.

```json
"user": {
  "id": "user_01GpKpLmNoPqRsTuVwXyZaBc",
  "email_address": "engineer@example.com"
}
```